One apply at a time is a rule that CI must enforce for Claude API resources managed as files. Consider two jobs running on different machines: the `ant` CLI's `ant apply` would not halt the second, because its check applies only when user, machine and lockfile are all identical for both runs. The limit has to come from the pipeline, and on a GitHub Actions job it is written `concurrency: ant-apply`.